A developer at a help-desk chatbot vendor sees that the terms were accepted five minutes ago and wants to flip the switch that stops Claude requests on Amazon Bedrock from being stored. The AWS account still carries traffic from customers nobody has reviewed.

Opting in to zero data retention (ZDR) for end customers has to wait, because it covers everything the account sends to the models in AWS's program. The vendor first checks which end customers are eligible, marks each eligible one, and moves everyone else's traffic out of the account.

Anthropic must also approve the AWS account. That approval is about the account and says nothing about whether particular end customers are eligible. It can arrive a few minutes after the terms are accepted. If more than an hour passes without it, the developer contacts the Anthropic account team.